**I'm catching up on Code with Claude talks. Wasn't there one where someone from Vercel talked with Anthropic? What was it about?**

Yes. The Code with Claude session "Architecting for model step-changes" was a fireside conversation between Guillermo Rauch of Vercel and Angela Jiang of Anthropic. Its subject was how Vercel architects for model step-changes. The session's description names three threads of discussion: the bets that paid off, the bets that didn't, and what becoming an "agent-pilled company" actually looks like inside a frontier platform team. The session page offers a recording to watch.